**Q: A colleague told me the agent features Anthropic showed at its May 2026 San Francisco conference were only open to a few large customers. Was that the case?**

Not according to Anthropic's recap. The May 12, 2026 recap of Code w/ Claude SF 2026 said the four new features were available to all developers. They belong to Claude Managed Agents on the Claude Platform, and Anthropic aimed them at helping teams build and deploy cloud-hosted agents at scale. The four are:

- **Dreaming**, a scheduled review of past sessions that curates memory
- **Multiagent orchestration**, in which a lead agent delegates to subagents
- **Outcomes**, which grades results against a developer's rubric
- **Webhooks**, which notify the developer when the agent is done